"Test setup" in the Claude Console, and the checks that come after it, need to probe a customer-held Enterprise Frontier Safeguards (EFS) S3 bucket. One IAM role in Anthropic's CloudFormation template covers this: it can put, get and delete test objects, versions included, in `verify/` and `safeguards-data/verify/`, and it can read how the bucket is configured. It is also permitted to fetch inventory manifests (`manifest.json` and `manifest.checksum`) below `inventory/` and `safeguards-data/inventory/`. That role is `anthropic-efs-${RoleDigest}-verify`, where RoleDigest is the stack's own 20-character value.